Anthropic's broker roles are IAM roles in Anthropic's AWS account, with names that begin `anthropic-storage-broker-` or `anthropic-review-broker-`. For Enterprise Frontier Safeguards (EFS, beta) customer-owned storage on Amazon S3, they make two calls, `sts:AssumeRole` and `sts:SetSourceIdentity`. The targets are only the setup's roles in the AWS account that holds your bucket, and the setup files grant these callers nothing more. Anthropic's Amazon S3 and AWS KMS work then runs as the setup's roles, which are principals in your own AWS account.